**I'm new to managing engineers and just opened Anthropic's guide on scaling agentic coding. What problem is it actually trying to help leaders like me solve?**

The foreword of Anthropic's guide on scaling agentic coding across an organization states the problem as a single question for technical leaders: "How do you scale agentic coding tools from a handful of early adopters to an entire engineering organization?" Anthropic calls this a critical question because of how the landscape shifted. According to the foreword, over the year before it was written, agentic coding tools like Claude Code became "table stakes" for engineers, meaning a baseline expectation, and served as a "force multiplier" for organizations of all sizes. The challenge it poses is spreading use from a few early users to everyone in engineering.